The `chat(userMessage)` helper here sends an identical request shape on every turn with the Claude TypeScript SDK. Compaction (beta; Fable / Mythos 5/5.1/5.2, Opus 4.6+, Sonnet 4.6+) summarizes earlier context server-side and triggers by itself when the context grows large. Storing all of `response.content` preserves `compaction` blocks.

```typescript
const messages: Anthropic.Beta.BetaMessageParam[] = [];

async function chat(userMessage: string): Promise<string> {
  messages.push({ role: "user", content: userMessage });

  const response = await client.beta.messages.create({
    betas: ["compact-2026-01-12"],
    model: "claude-opus-5-6",
    max_tokens: 16000,
    messages,
    context_management: { edits: [{ type: "compact_20260112" }] },
  });

  messages.push({ role: "assistant", content: response.content });

  const textBlock = response.content.find(
    (b): b is Anthropic.Beta.BetaTextBlock => b.type === "text",
  );
  return textBlock?.text ?? "";
}
```